# Decision guide: reading the verdict from `/ip-legal:invention-intake`

The `invention-intake` skill, part of the ip-legal plugin in Anthropic's claude-for-legal GitHub repository, screens an invention disclosure and gives one of three bottom-line verdicts.

| Verdict | What it calls for |
|---|---|
| PURSUE | Schedule a prior-art search and attorney review. |
| INVESTIGATE | Gather more information on a specific open item. |
| DECLINE | The screen states the concrete reason. |

**Look at the top of the output first.** A flag reading **time-sensitive** is required there under either of two conditions. One is a US disclosure made within the past year. The other is any public disclosure at all when foreign rights are in scope.

**Ask whether an obvious disqualifier turned up.** The skill gives three examples of what it is built to catch: an invention that is already on the market, one that was publicly disclosed two years ago, and one that is plainly an abstract idea.

**Ask whether the obvious go-aheads are present.** These are a new mechanism, a technical advance, a recent conception, and use that has been kept secret.

**Expect cases in the middle to need outside work.** The skill's wording is: "Everything in between needs a prior-art search and a registered practitioner's review."

**Do not read PURSUE as an opinion on patentability.** According to the skill, such an opinion depends on a prior-art search, full claim construction, and the judgment of a registered patent attorney or agent. A PURSUE verdict only schedules the search and the attorney review.